The `<analysis-instructions>` block of `SESSION_MEMORY_PROMPT`, in the Claude Cookbook's session memory compaction recipe (January 2026, Python, `claude-sonnet-4-6`), asks Claude to analyze a long conversation's transcript inside `<think>...</think>` tags before it writes the compressed summary. Six questions guide that analysis, running from the original request to the details that have to be kept.

```text
<analysis-instructions>
Before generating your summary, analyze the transcript in <think>...</think> tags:
1. What did the user originally request? (Exact phrasing)
2. What actions succeeded? What failed and why?
3. Did the user correct or redirect the assistant at any point?
4. What was actively being worked on at the end?
5. What tasks remain incomplete or pending?
6. What specific details (IDs, paths, values, names) must survive compression?
</analysis-instructions>
```